Ask how long a job will take a human team without mentioning the team, and the answer may reflect the model's own pace. That assumption is typical of estimates from Claude Opus 5.6, and saying in the prompt that people will do the work addresses it. Other differences from Claude Opus 5.5 also merit prompt changes: tool calls can precede any stated plan, research tasks can involve more reading, and the writing of Claude Opus 5.6 is more concise.